**How `schema_enforcement_failed` trims strict tool calls**

`schema_enforcement_failed` affects strict tools (tools defined with `strict: true`, whose input follows a JSON schema) in a specific order. When a Claude model later than Claude 5.5 stops for this reason, the Claude API omits the call that doesn't match its schema and every call that follows it. Calls that came before the mismatch can remain in the response. When streaming, the block for the mismatched call can be left open.